# How to check a user profile's standing in a program with the Claude API

In the Claude API, a user profile represents one end customer of your platform. A program is a set of capabilities or exemptions that Anthropic approves for the entity behind the profile, and the `UserProfilePrograms` object gives the profile's standing in each one.

**1. Find the profile.** Call `GET /v1/user_profiles`. The sort field, `UserProfileListOrderBy`, is `created_at` by default and can be `name` instead. Sorting by name ignores letter case and puts unnamed profiles last. The direction, `UserProfileListOrder`, is `asc` or `desc`.

**2. Retrieve it by ID.** Retrieving the profile reports every program, which not every response does.

```
GET /v1/user_profiles/{user_profile_id}
```

**3. Handle `null` carefully.** A program can read `null` for three different reasons:

- The profile has no status in that program.
- Your organization is not entitled to read programs.
- The response that you are reading does not report that program.

Retrieval in step 2 removes the third reason, leaving the other two.

**4. Read the status in the program's own terms.** `UserProfileProgramStatus` is `active`, `pending` or `rejected`, and each program's `status` field defines those values for that program. In Enterprise Frontier Safeguards, for example, `pending` means that Anthropic's decision is awaited, `active` means that Anthropic has approved the entity for the program, and `rejected` means that Anthropic has declined the entity or removed it. An `active` status there does not mean that any one feature is approved, so the feature must be read in `features`.

**5. Skip unfamiliar keys.** Anthropic may add programs. When the object contains a key that your code does not recognize, ignore it.